**When is risk detection worth turning on?**

*I lead a small team running self-hosted Claude Managed Agents. How do I decide whether we need it?*

Risk detection has Claude review your agents' sessions daily and report risky behavior. It fits well in three situations:

- **Your agents touch code, credentials, or internal systems.** It can show when an agent misuses that access, which spares your team from reading every session history.
- **You want guidance on fixing a risk.** Each finding includes a recommended fix.
- **You want to stop an agent that repeatedly takes risky actions.** Risk detection can pause agents automatically.

If one of these describes your deployment, choose the agents to cover and run a first check.